**Question:** I've been writing software for years, mostly in languages other than Python. Someone told me Claude only really does Python. True?

**Answer:** That's only partly right. Python is the language Anthropic's Claude is best at, but Claude knows how to code in all major programming languages. If you work in a major language other than Python, Claude can still help you. Many developers would recognize the role it plays as a "pair programmer," meaning a coding partner who works through the code alongside you, and Claude can be extremely helpful in that role. Expect its strongest results in Python, with coverage across the other major languages as well.